**Is a Claude Code mod's shader file ordinary TypeScript?**

*It ends in `.ts`, so I was going to split my noise helpers into a second file and use a `while` loop for ray marching.*

Neither will work. The shader file behind a `Shader` backdrop is a subset of TypeScript: `while` loops, recursion and imports from other files are all off the table. Keep your helpers in the one file. Importing from `claude-code/shader`, the module Claude Code provides, is how you get the built-in functions, and a `for (const pointer of pointers)` loop over the pointers is fine.

For the complete rules and the list of functions you can call, get the type definitions with the Claude Code CLI and search them for `claude-code/shader`. The `Shader` element needs Claude Code v2.1.326 or later in the Desktop app's Code tab.